The Zoom plugin is a partner-built Claude plugin for planning, building and debugging Zoom integrations, kept at `partner-built/zoom-plugin` in Anthropic's `knowledge-work-plugins` GitHub repository. Its `zoom-apps-sdk` skill includes a troubleshooting page titled "Common Issues", which gives quick diagnostics for Zoom Apps SDK problems. The page has four working parts: a table matching issues to causes and solutions, a list of SDK error codes, a branching diagnostic workflow, and runtime debug checks written in JavaScript.